**Choosing the model that evaluates a stop hook in Claude Code**

A user who wants a particular model to evaluate a prompt-based stop hook names it in the hook's `model` parameter, available since Claude Code 2.0.41. Several other needs were covered by that version. Hook timeouts became customizable in the SDK. Output styles could be shared and installed through plugins. The upstream branch got set automatically whenever a session was teleported from web.